Patch quality jumped and human review took less time once a model had concrete feedback to iterate against. The feedback came from the proof of concept, or PoC, that demonstrated the exploit: the harness told the model to run it again on the patched code to validate the fix. Until then the generated patches had been a mix of good and bad. This was one pentester's experience, as recounted in Anthropic's guide on working with Claude Opus, "Using LLMs to secure source code."